An agent that keeps working but lacks the tools you expected may have lost contact with an MCP server, since self-hosted Claude Managed Agents carries on without tools from one it can't reach. Repair the authentication or connection problem first. For an MCP server in your own network, confirm that reaching a private address is allowed. A message to the session then triggers a retry for most failures. The rest are never retried and require a new session, which after a `401` must be given a vault with the credential.